"Claude Rearview Roadmap Review: November 2026" is the title of an Anthropic webinar that was scheduled for November 19, 2026, from 1:00 to 2:00 PM PT. Anthropic billed it as a live look back, given by the Anthropic product team, at what had shipped. The session was also meant to cover what each change means for an organization's admins and for its users.